**Which headers does the List Compliance Roles request take?**

*I'm writing a thin HTTP wrapper and marked `x-api-key` as mandatory in my types. Is that right for this endpoint?*

Make it optional. The List Compliance Roles endpoint of the Claude Compliance API, `GET /v1/compliance/organizations/{org_uuid}/roles`, lists two request headers. The first is `anthropic-version`, a string. The second is `x-api-key`, an optional string. Only `x-api-key` carries the optional marker.

Anthropic's example request for this endpoint omits `x-api-key`. It sets `anthropic-version: 2026-10-21` and supplies the Compliance API key in an `Authorization` header instead:

```bash
curl https://api.anthropic.com/v1/compliance/organizations/$ORG_UUID/roles \
    -H 'anthropic-version: 2026-10-21' \
    -H "Authorization: Bearer $ANTHROPIC_COMPLIANCE_API_KEY"
```